**`sshClientPath` and `sshTransport` (beta)**

`sshClientPath` and `sshTransport` are two beta keys in Claude Desktop's managed configuration. `sshClientPath` is a string for the SSH client program and was added in v1.46388.1 (2026-09-04). `sshTransport` is an enum for the SSH connection engine, added in v1.52386.0 (2026-09-10), and it takes `auto`, `system-openssh` or `builtin`. Both keep their MDM names in JSON (local file or bootstrap remote configuration), where they sit under `codeSurface`:

```json
{
  "codeSurface": {
    "sshClientPath": "<string>",
    "sshTransport": "<auto|system-openssh|builtin>"
  }
}
```